**Q: How can my app tell when someone runs `/clear` mid-session? Also, could the fix break my exhaustive message matching?**

Watch for `ConversationResetMessage`. Version 0.2.137 of the Claude Agent SDK for Python added this dataclass to surface the CLI's `conversation_reset` frame. It lets an application detect that `/clear`, or another flow that discards the transcript, has reset the conversation during a session. Its fields are `new_conversation_id`, `uuid` and `session_id`.

Your second concern is valid. The addition widened the `Message` union, so code that matches every message type exhaustively with `assert_never` needs updating to handle `ConversationResetMessage`.